Rollback steps and an escalation path belong in an operational runbook, alongside a step-by-step procedure, the prerequisites and access needed, and a statement of when the runbook should be used. This five-part outline for runbooks is set out in anthropics/knowledge-work-plugins by the Engineering plugin's skill named `documentation`.